Priya runs the back office of an online furniture shop and has written a prompt for each of several thousand product descriptions. She wants to hand all of them to Claude as one job instead of sending each prompt separately.

The Claude API has an endpoint for this, named Create a Message Batch:

```
POST /v1/messages/batches
```

A Message Batch is a group of Message creation requests, each of which asks for one Message. A `POST` to `/v1/messages/batches` sends that whole group together. For Priya, each product prompt becomes one Message creation request, and the collection goes out as a single batch. The method matters, because the same path called with `GET` is a different endpoint, List Message Batches, which lists existing batches and does not create one.